A developer who wants a Claude model to spend more or fewer tokens on a task, whether on thinking, on written text or on calling tools, has one setting that governs all three, and it is called effort. How a change is divided among those uses depends on which model is running. An agent built on the Claude API will usually also make a different number of calls per task once the level moves.